The `policy-drafting` skill in Anthropic's employment-legal plugin (anthropics/claude-for-legal) gives the core policy, the single text that applies everywhere, a five-part structure:

- Purpose: one sentence on why the policy exists
- Scope: who it applies to
- The rule: what is required, permitted or prohibited
- Process: how to request, who approves, what happens if
- Questions: who to ask

Employees should be able to understand it without a lawyer. The skill says to avoid "heretofore," "notwithstanding" and nested exceptions, since the document is a handbook policy, not a contract.